More than twice the account's cost per conversion is one threshold at which Windsor.ai's Claude plugin flags an ad group; spending with no conversions is the other condition. The check covers Google Ads, Microsoft Ads and Yahoo! JAPAN Ads, and fixes follow once the user has approved them. In Windsor.ai for Search Ads, the slash command that does this is `/wasted-spend`.